# How to time model, effort and speed changes in a Claude Code session

Claude Code's prompt cache lets each request reuse the conversation that the API already processed. These steps keep setting changes from discarding it unnecessarily.

1. **Choose the model early.** If you run `/model` at the terminal later, Claude Code asks for confirmation only when two conditions both hold: the cache is still warm (its entries haven't expired), and the model you picked didn't produce the last response. To change that behavior, use a PreModelSwitch hook, which can either require the confirmation or skip it.

2. **Enable fast mode at the start, if you want it.** Fast mode and standard speed don't share a cache, so a request made after a toggle in either direction can't draw on the other speed's entries. On the first activation in a conversation, all content so far is billed as a cache write at fast mode pricing. A short conversation keeps that charge small.

3. **Know when the fast mode charge lands.** Turning it on while Claude is working lets the current turn finish at standard speed, and the charge falls on the first request of your next turn. Should `/fast` also switch your model, that model switch starts a fresh cache from the next request in the turn already running.

4. **Check whether effort changes keep the cache in your setup.** On Fable 5.1 and later, Opus 5.5 and later, Sonnet 5.5 and later, and Haiku 5.5, with an API key or a Claude subscription, the cache stays intact by default and Claude Code applies the new effort level without asking. On those models the next request gets no cache hits if you set `CLAUDE_CODE_DISABLE_EXPERIMENTAL_BETAS` or your organization has a HIPAA configuration.